**Q: Our internal MCP servers live inside our private network. Does Claude Platform have anything for reaching them, and how mature is it?**

The feature to look at is MCP tunnels. Its purpose is to let you connect to MCP servers that sit in your private network, which describes your internal servers.

On maturity, MCP tunnels became available on May 19, 2026 as a research preview, so account for that status when you plan around it. Don't confuse it with self-hosted sandboxes for Claude Managed Agents, released the same day: those are an alternative to running tool execution in Anthropic's infrastructure, while MCP tunnels concerns connecting to private MCP servers.